**List Plugin Installation Settings with curl**

List Plugin Installation Settings, in the Claude API's Plugins API for Claude Enterprise organizations, can be called with curl as shown below. `$PLUGIN_ID` holds the ID of an organization-owned Plugin. `$ANTHROPIC_API_KEY` holds an accepted key, such as an Admin API key with the `read:plugins` scope, sent as a Bearer token. The `anthropic-version` header is needed here because the request omits the optional beta header.

```bash
curl https://api.anthropic.com/v1/organizations/plugins/$PLUGIN_ID/installation_settings \
    -H 'anthropic-version: 2026-10-21' \
    -H "Authorization: Bearer $ANTHROPIC_API_KEY"
```